Two offerings on AWS, two on Google Cloud and one from Microsoft can all be reached from Python with a single client library. The AWS pair is Amazon Bedrock and Claude Platform on AWS. The Google pair is Claude Models on Google Cloud in its Anthropic managed and Google managed forms, and the fifth is Microsoft Foundry. The library that integrates with them, and that supports sync calls, async calls and streaming for the Claude API, is the Anthropic Python SDK.